**Design note: rotating refresh settings on MCP OAuth vault credentials**

This note covers a tool that maintains MCP OAuth credentials (`auth.type` of `"mcp_oauth"`) in Claude API vaults through the beta Update a Credential endpoint. Refresh settings go in the `auth.refresh` object, which has three optional fields.

`refresh_token` replaces the stored OAuth refresh token and takes 1 to 8192 characters. `scope` sets the OAuth scope for refresh requests, up to 8192 characters. To clear the stored scope, the tool sends an empty string. `token_endpoint_auth` holds the parameters for authenticating at the token endpoint and comes in two types:

- `"client_secret_basic"` uses HTTP Basic authentication.
- `"client_secret_post"` uses POST body authentication.

Both accept an optional `client_secret` that replaces the stored OAuth client secret. For `client_secret_basic`, its length is 1 to 512 characters.

Two rules shape the design. First, a client secret can be replaced only on a credential that already uses `client_secret_basic` or `client_secret_post`, so the tool offers secret rotation for those credentials alone. Second, the credential keeps its current `token_endpoint_auth` type even if the `type` sent with the secret is the other one. The tool therefore has no option to switch methods during rotation, and it sends the type that the credential already uses so that the request reflects the outcome.

This body rotates the secret on a `client_secret_basic` credential and clears its scope:

```json
{
  "auth": {
    "type": "mcp_oauth",
    "refresh": {
      "scope": "",
      "token_endpoint_auth": {
        "type": "client_secret_basic",
        "client_secret": "NEW_CLIENT_SECRET"
      }
    }
  }
}
```